**Availability of `AskUserQuestion` (Claude Agent SDK)**

`AskUserQuestion`, the tool through which Claude asks the user clarifying questions, is available by default in the Claude Agent SDK. That changes once you specify a `tools` array to restrict Claude's capabilities. The array must then contain `AskUserQuestion`, or Claude won't be able to ask clarifying questions. A read-only agent limited to `Read`, `Glob` and `Grep` keeps the ability with this TypeScript option:

```typescript
tools: ["Read", "Glob", "Grep", "AskUserQuestion"]
```